**My segment happens in the same bedroom as the creator's selfie. So I start the prompt with "Edit" and leave out any description of the room, correct?**

Correct on both counts. The QuickDesign skill tells Claude that, by default, every `nano-banana-2` edit destined for UGC (creator-style) content starts with `Edit @Image1: ...` and not `Compose ...`, where `@Image1` is the avatar photo. It then applies a setting check: when the segment's setting matches the avatar's setting, the prompt should not list scene tokens, meaning descriptive phrases such as "cream walls" or "soft natural daylight". Claude is told to trust the reference image instead. The skill's reasoning is that `nano-banana-2` reads such phrases as a fresh scene description and re-paints them even when the selfie already shows them.